A talent partner wants to try Claude but can't tell how she would judge the output. Picking a task she has done several times, such as a new hire's first-week plan, fixes that, because she knows what good looks like. In a Claude project holding her files, she names the audience and form, the sources, and how to treat gaps:

```text
Draft the first-week plan for our new Senior Data Engineer, who starts in London on Monday 21 September. Make it a doc I can share with the hiring manager to edit. Build it from our onboarding template and the hiring manager's notes in this project, use the leave addendum for London, and cite the files you used. List any assumptions at the end. Where something is missing or still unconfirmed, say so instead of filling it in.
```

The plan opens beside the chat as an editable doc.